Pharmacy staff use an internal lookup tool built on the Claude API, and they tell its developer only that it "drags." His dashboard shows a single average per request, which doesn't explain the complaint.

Latency for a Claude API application is judged per completed task, on the wait its users actually feel. Four measures name where that wait comes from:

- **Time to first token (TTFT):** how long until the response starts, even if the first token is thinking.
- **Time to first visible output:** how long until the first text or the start of a tool call arrives.
- **Time to finish:** how long until the response is complete.
- **Output speed:** tokens per second between the first token and the last, thinking included.

He should define the task as one staff question fully answered, then look at it through all four measures to see which one matches the complaint.